Claude enterprise search, offered on Team and Enterprise plans, is permission-aware. A user only sees search results from data they have permission to access in the original systems. Authentication for connectors happens at the user level, so each person enables connectors with their own credentials. All data access follows the organization's existing security controls and policies.